Deciding what to cut from a set of instructions for Claude comes down to checking each passage for need, prior knowledge and cost. The author asks whether the explanation is truly necessary, whether Claude can be presumed to know the material, and whether the paragraph is worth the tokens it takes up. What survives is the context Claude lacks. These checks follow from the baseline that writers of Agent Skills are told to adopt, namely that Claude is very smart to begin with.